How many versions are needed, what differs from one to the next, and what must remain fixed? Answering those three questions in the prompt supplies the version rules for turning one page into materials for several audiences. Alongside those rules, the user attaches the learning objectives or standards the output has to match, plus the original page as a PDF, a scan or a photo. Together these items are the required context for this kind of adaptation task in Claude Cowork with Claude Opus 5.5.